**I have request timestamps for every conversation in our Claude app. What should I compute from them to choose a prompt cache lifetime?**

Compute the gap between each request and the next within a conversation, then bucket the gaps: under 5 minutes, 5 minutes to an hour, over an hour. Three rules apply to any model:

- Turns seconds apart: keep the 5-minute default.
- About 1 gap in 20 or more in the middle bucket, few over an hour: use the 1-hour duration.
- About 60% or more of your over-5-minute pauses also pass an hour: go back to the 5-minute default.

Model-specific guidance outranks these. Claude Opus 5.5, Sonnet 5.5, Fable 5.1 and Fable 5.2 have their own rules, some favoring a 5-minute cache kept warm by keep-alive requests.